**Q: I heard that just one engineer at Sentry shipped their first Claude Managed Agents integration. Is that true?**

Yes, according to Anthropic's case study on Sentry. A single engineer shipped the initial integration, and it took weeks instead of months. The integration links Seer, Sentry's AI debugging agent, to a Claude agent that writes fixes and opens pull requests. Indragie Karunaratne, Sentry's Senior Director of Engineering, AI/ML, pointed to a saving beyond the build itself: “Managed Agents not only allowed us to build the initial integration in weeks instead of months, but has also eliminated the ongoing operational overhead of maintaining bespoke agent infrastructure.”